Removing an agent's system prompt in Claude Managed Agents takes an explicit `null`; leaving the field out of the request keeps the existing prompt, because omitted fields are preserved. The same clearing works for the description, but not for the model or the name. These rules govern the scalar fields `system`, `description`, `model` and `name` on `POST /v1/agents/{id}`, each of which is replaced when the update gives it a value.

This body clears the system prompt and leaves the other fields alone:

```json
{"system": null}
```